Retrieving an RBAC Group's Claude Code managed settings through the Claude API yields a response with the group's ID (`rbac_group_id`), its status (`rbac_group_status`), its settings document (`settings`), two timestamps (`created_at` and `updated_at`) and a `type` that never varies from `claude_code_rbac_group_managed_settings`. Together these six fields form a `BetaClaudeCodeRBACGroupManagedSettings` object, the return value of Get RBAC Group Claude Code Managed Settings. The endpoint is in beta, and access is restricted to Claude Enterprise organizations.